While building a chatbot for a hotel's front desk, a developer browsed the code of the library that calls Claude and found a handy helper. It could be imported without trouble, though it was documented nowhere. Months later a minor update arrived and the import failed.

The Anthropic Python SDK (the `anthropic` package) allows for this. Although it generally follows Semantic Versioning (SemVer), it may release certain backward-incompatible changes as minor versions. Among them are changes to library internals that are technically public but not intended or documented for external use. Being importable does not protect such code until the next major version.

The fix is to rewrite the chatbot against documented interfaces, such as the `Anthropic` client and `client.messages.create`. The Python API Reference lists every API method and parameter, so the developer can look a method up there before depending on it.